# Pre-flight checklist before a Cloud Storage bucket is tied to an EFS workspace

Enterprise Frontier Safeguards (EFS) is a beta feature. Its customer-owned storage keeps a workspace's Sealed Safety Data in a bucket in your own cloud account. A Google Cloud Storage bucket goes into service one workspace at a time: you select it in the Claude Console once **Test setup** passes, or attach it through the Admin API once it is activated. Work through these checks first.

- [ ] **Is this the right organization?** Verify that your Console session, or your Admin API key or token, belongs to the Anthropic organization whose workspaces will use the bucket. The first successful attach request makes the External Storage (Anthropic's record of the bucket) impossible to delete. Saving or creating a workspace with the bucket selected does the same to the Console's storage destination. No other Anthropic organization can use the bucket for customer-owned storage afterward.
- [ ] **Are there two separate keys?** A customer-managed key stays attached to a workspace permanently. It should not be the bucket's own encryption key.
- [ ] **Have you discussed scale?** Anthropic limits how many buckets and how many workspaces you can have. Beyond a limit, data doesn't reach your bucket, and the Console displays no error. Raise plans for a second bucket or many workspaces with your Anthropic account team before you select or attach.
- [ ] **Does Legacy Zero Data Retention (ZDR) apply?** On Claude Models on Google Cloud (Anthropic managed), a Legacy ZDR organization should consult its account team first, since Sealed Safety Data might land in Anthropic-managed storage at first. In the Console, use a new workspace, and pick the **Enterprise Frontier Safeguards** card and the bucket during creation.
- [ ] **Who reviews cases?** Anthropic Human Review is always off under EFS, so Safety Cases are your team's to review.